**Six unrelated texts, one question, and the fifth one wins**

Ask "When is Apple's conference call scheduled?" of a corpus that also covers diet, plants, electronics, rivers and Shakespeare, and only one text answers it. With all six texts and the question embedded as vectors by Voyage AI's `voyage-4` model, the closest match is document number five:

```text
Apple's conference call to discuss fourth fiscal quarter results and business updates is scheduled for Thursday, November 2, 2023 at 2:00 p.m. PT / 5:00 p.m. ET.
```

This demonstration of semantic search is the Voyage AI quickstart example in the Claude Platform embeddings guide.